The clinical-trial-protocol skill in the anthropics/healthcare GitHub repository states that "Clinical trial protocols are complex, high-stakes documents requiring expertise across multiple disciplines." Under the heading "PROFESSIONAL CONSULTATION STRONGLY RECOMMENDED", it says that consulting clinical trial experts, biostatisticians and regulatory affairs specialists is essential before proceeding with clinical study planning. The statement is part of the disclaimers attached to the preliminary protocols that the skill generates.